Walter, a retired engineer new to Claude, was told by his daughter to try a different model for his genealogy questions. He searched through menus for some time without finding where to make the change.

The control sits in the chat itself. To switch models in a Claude chat:

1. Click the model name next to the send button.
2. Pick a model from the list, or click "More models" to see additional options.

Walter can do this at any moment in a conversation, and the model he picks takes over starting with Claude's next response. If he is on the Free, Pro, or Max plan, he will not find Claude Haiku 4.5 under "More models," because Anthropic removed it from the selector in chat, Claude Cowork, and Claude Design on October 29, 2026, with Claude Haiku 5.5 as its replacement.